An esports statistics site wants its Claude-related trace records to go through a dedicated pipeline that the AI team owns, apart from the one that the web servers use. The developer works in TypeScript and does not want to disturb the site-wide setup.

By default, the Anthropic SDK sends its OpenTelemetry spans (trace records) to the tracer provider that the application registered. A tracer provider is the object that creates spans and passes them to an exporter. The `tracer_provider` option lets him choose a different one for the SDK's spans.

In TypeScript he sets `tracerProvider` within the client's `openTelemetry` option; Java and PHP use that spelling too. Go has `option.WithTracerProvider()`, Rust has `OpenTelemetry::tracer_provider()`, and C# uses `AddSource("com.anthropic.sdk.csharp*")`. Passing `openTelemetry` overrides the option's environment variables as a whole, so he restates any other settings there.